Even at `low` effort, Claude Fable 5.2 beat Claude Opus 5.5 at `high` on Anthropic's internal defect-search benchmark, with both models working alone on Claude Managed Agents. Its mean F1 at `low` was 0.866 for $357 USD per run: 1.6 points ahead (95% interval 0.3 to 2.9) at 1.5 times the cost. Raised to `high`, Claude Fable 5.2 scored 0.909 for $563 USD, widening the lead to 5.9 points at 2.4 times the cost. Its runs took place November 3 to 4, 2026, before its release.